A Claude Mythos 5.2 executor, the model handling the request when the advisor tool is used, needs an advisor from a list of two. The advisor's `model` is set to `claude-mythos-5-2` or to `claude-fable-5-2`. The advisor tool is in beta. When moving the executor up from Claude Mythos 5, update the advisor's model name in the same change.